Regional exports that arrive in different formats can be merged into one consolidated summary, with variances marked for review, in Claude for Excel. That tool is also shown updating a second-half (H2) budget for a new headcount plan, leaving a flag and note on each changed cell. A third illustration turns an earnings transcript and filing into a peer comparison, or comps table, in Excel, with a PowerPoint slide in front of it. All three are finance examples, built on sample data, from Anthropic's Claude product overview page.